OneSignal is a connector listed in the Claude marketplace on claude.com. Its listing describes it as "Agentic access to OneSignal's customer engagement platform for messaging, users, and analytics." The connector is provided as the OneSignal MCP server, where MCP stands for Model Context Protocol, the protocol through which AI agents call outside tools. The marketplace page carries an "Add to Claude" link and names the server's tools, among them `list_apps`, `create_user` and `list_messages`.